**Always allow for connector tools**

Always allow for connector tools is an organization setting that applies to the new unified Claude experience (Chat and Cowork unified) on Enterprise plans. When it is off, members can't give a connector tool a standing approval, and Claude asks each time. Two cases fall outside it: scheduled tasks, and tasks on a member's computer in Automatically approve mode. To limit a connector tool in scheduled tasks in the cloud, admins set that tool to Needs approval or Blocked.